For four months, a technical recruiter has tried to fill a job maintaining a billing system written in an old programming language. Experienced applicants are rare, and the recent graduates who apply have never used the language. The hiring manager suspects the job posting.

Anthropic's Code Modernization Playbook points to a broader cause, which it lists under talent acquisition and retention, one of three trends it says block digital transformation. According to the guide, as software technology evolves at an exponential pace, expertise in older systems becomes increasingly scarce, and fewer technical professionals are proficient in legacy programming languages and architectures. Meanwhile, young developers graduating from computer science programs have been trained on modern languages and cloud-native architectures. The playbook concludes that positions requiring old languages are increasingly difficult to fill.